Why would a turn upload the whole conversation again although no thread expired and no error was raised? In the Python pattern for sending `thread` yourself (message threads, the Claude Messages API beta that keeps a conversation server-side for a short time), this follows a refused reply. The code drops the stored response id and exits without recording the turn, so nothing remains to continue from. If threading is still enabled, the next request opens a fresh thread. The trigger is the `refusal` value of `stop_reason`:

```python
if reply.stop_reason == "refusal":  # don't continue this thread
    previous_id = None
    return reply
```